A junior marketer sees teammates asking Claude for help in the campaign's Slack channel. She holds back, afraid that a request will be charged to her, and asks a senior colleague to post questions on her behalf.

She can ask directly. When Claude Tag, which puts Claude in Slack on Team and Enterprise plans, is in a channel, anyone there can hand it work by default, by mentioning `@Claude`. Channel work bills to the organization and not to the person asking. An Owner can restrict use to people in the Claude organization or, on Enterprise, to specific roles, so that setting is the exception to check.

If her workspace didn't have Claude Tag yet, she couldn't set it up herself. Setup is run by an Owner in the Claude organization, so that is the person to ask.